A systems administrator starts a Claude Code session by musing about slow backups. Twenty messages later it is clear he wants the backup job changed, but nobody has stated what "fixed" would mean, and he vaguely recalls deciding something about this a month ago.

The Baton plugin's `baton-task` skill covers this shift from talk to work. It tells Claude to form the task before researching it or acting on it. That involves three things: recognising when a conversation has turned into a task or a decision, reading back what was already done and decided, and writing down the goal together with a checkable criterion. For the administrator, last month's decision would be read back first, and the backup work would get a stated goal and a test for completion before any changes begin.